The Prior Authorization Review Skill is a Claude Code skill that lives at `skills/prior-auth` in Anthropic's Claude for Healthcare plugin, published in the GitHub repository anthropics/healthcare. It helps automate the prior authorization (PA) review process that a health insurance payer professional carries out. The skill processes PA requests arriving from healthcare providers, validates medical necessity against coverage policies, and generates proposed authorization decisions. Each proposal comes with complete documentation, and the payer professional reviews it and signs off.